**Test plan for a reconnecting client**

These cases exercise the code that finds unanswered tool calls after a client reconnects to a Claude Managed Agents session with async tools (beta, `managed-agents-2026-04-01`). Each one feeds the client a prepared event history.

1. **Late event.** Make a tool call readable only after a later event was already read. Pass if the client finds it, which requires listing the threads and reading every thread's events from the start, with no resume point.
2. **Subagent duplicate.** Put one call in both a subagent's thread and the primary thread, since the primary thread also lists its subagents' calls. Pass if one entry remains.
3. **Candidate filter.** Mix custom tool calls with built-in and MCP calls. Pass if the client keeps the custom calls and those whose `evaluated_permission` is `ask` (`evaluatedPermission` in Java and PHP, `EvaluatedPermission` in C# and Go).
4. **Already handled.** Add a result on the calling thread for one call, and a confirmation there for a built-in or MCP call. Pass if both are dropped.
5. **Terminated thread.** Pass if its calls are dropped, as the thread accepts no further input.
6. **Exhausted retries.** Give an idle thread a latest `session.thread_status_idle` event with `retries_exhausted`. Pass if the client matches it by `session_thread_id` (Java `sessionThreadId`, PHP `sessionThreadID`, C# and Go `SessionThreadID`) and drops that thread's calls, which the server closes when the thread next runs.
7. **Recorded and alive.** Place a call in the client's record of started calls. Pass if it isn't started again and its result is sent once available.
8. **Recorded and lost.** Discard the work behind a recorded call. Pass if the client sends an error result stating that the outcome is unknown.